**Q: I heard that AI use among American workers doubled in about two years, according to Anthropic's numbers. Is that right?**

That matches the figures. The September 2025 Anthropic Economic Index found that 40 percent of employees in the U.S. reported using AI at work. In 2023, the share was 20 percent. Two conditions matter when quoting these numbers: they cover the U.S. only, and they reflect what employees reported about their own use. Anthropic cited the finding again in its April 30, 2026 article "Building AI agents for the enterprise," where it described the gains as significant.